`agreement_type` is the column in the "M&A Diligence — Standard" schema, part of the tabular-review skill in Anthropic's claude-for-legal repository, that identifies what kind of agreement each of the target's contracts is. It has the type `classify` and fourteen options, the last of them being `other`.

```yaml
    - id: agreement_type
      label: "Agreement Type"
      type: classify
      options: [msa, purchase_order, license_in, license_out, lease, services, supply, distribution, nda, joint_venture, loan, guaranty, employment, other]
      prompt: "What kind of agreement is this?"
```